**Spotting an unmocked MCP server in plugin eval output**

By default, Claude Code's `claude plugin eval` command (v2.1.269 or later) replaces a plugin's MCP servers with substitutes that answer from Markdown mock files. If you wrote no mock files for one of those servers, the progress output tells you. Look at the case's `mocked:` line, where that server is listed with the plugin name and server name filled into the form `plugin_<plugin>_<server>[not started: no mock]`.